# How to get a single category label from Claude in Python

These steps use the `anthropic` Python SDK and Claude Haiku 5.5 to label a support ticket, following the Claude Cookbook guide "Classification with Claude". The variable `categories` is assumed to hold your category definitions as a string.

1. Write a template that wraps the definitions in `<categories>` tags and the ticket in `<ticket>` tags, and end it by asking for only the label between category tags.
2. Substitute the `{{categories}}` and `{{ticket}}` placeholders with `.replace()`.
3. Call `client.messages.create` with `stop_sequences=["</category>"]`. A stop sequence is text that ends generation, so Claude halts immediately after the label.
4. Join the text blocks of the reply and keep what follows `<category>`.

```python
import textwrap
import anthropic

MODEL = "claude-haiku-5-5"
client = anthropic.Anthropic()

def simple_classify(X):
    prompt = (
        textwrap.dedent("""
        You will classify a customer support ticket into one of the following categories:
        <categories>
        {{categories}}
        </categories>
        Here is the customer support ticket:
        <ticket>
        {{ticket}}
        </ticket>
        Respond with just the label of the category between category tags.
        """)
        .replace("{{categories}}", categories)
        .replace("{{ticket}}", X)
    )
    response = client.messages.create(
        messages=[{"role": "user", "content": prompt}],
        stop_sequences=["</category>"],
        max_tokens=4096,
        model=MODEL,
    )
    text = "".join(b.text for b in response.content if b.type == "text")
    return text.split("<category>")[-1].strip()
```

Two details explain the last two lines. The stop sequence trims the closing tag, so the reply has the form `<category>Label`, and the parser splits on the opening tag only. The reply may also be preceded by a thinking block, so the code filters `response.content` on `b.type == "text"` and ignores other block types. The final `.strip()` removes surrounding whitespace, leaving a bare name such as `Billing Inquiries`.